When an organization wants to stop an API key from working but keep the option of restoring it, the Claude API offers a reversible off switch. A POST to `/v1/organizations/api_keys/{api_key_id}/disable` leaves the key off until someone enables it again, and a POST to `/v1/organizations/api_keys/{api_key_id}/enable` brings a disabled key back on. These two endpoints are named Disable API Key and Enable API Key.